**Aren't plugin skills in Claude Cowork fixed? /org-planning doesn't quite follow how our team works, and I thought I was stuck with it.**

They aren't fixed. A plugin skill in Claude Cowork, such as `/org-planning` from the Human Resources plugin, is a starting point. You can customize it with your own practices and expertise, or save what you've done in a task as a skill of your own. After working through an engagement survey, for example, send Claude this prompt:

```
Make what we've done in this task so far into a skill, or edit the /org-planning skill with my feedback.
```

It takes a few minutes of conversation, and from then on the skill runs with your standards.